**Can someone explain what really separates the certificate modes for MCP tunnels in Claude Enterprise? The names blur together for me.**

Three options exist, and the difference is how much you leave to the tunnel stack's setup component.

- **Setup token:** the setup component creates and adds the certificate authority (CA), and it issues and renews the server certificate.
- **Your own CA:** you create the CA and an Owner adds it, while the setup component still handles the server certificate.
- **Your own server certificate:** you create the CA, an Owner adds it, and you issue and renew the server certificate.

The CA key is in the deployment for the first two options, and in your own certificate system for the third.